An `events` request to a Claude Managed Agents session can carry several `user.tool_confirmation` events at once. Each one answers a single paused tool call, identified by the `sevt_...` ID of its triggering event, and the results can differ within the batch. Include confirmations only for events whose `evaluated_permission` is `"ask"`, since any other confirmation is rejected with a 400. These two can travel together:

```json
{ "type": "user.tool_confirmation", "tool_use_id": "sevt_abc123", "result": "allow" }
{ "type": "user.tool_confirmation", "tool_use_id": "sevt_def456", "result": "deny", "deny_message": "Read .env.example instead" }
```